The training file is finished, but it sits on a research assistant's laptop, and he is unsure how Amazon Bedrock is supposed to read it. For finetuning Claude on Bedrock, the dataset should be available on Amazon S3. The Claude Cookbook's August 2024 tutorial on finetuning Claude 3 Haiku writes it to a bucket that the user controls, with the Python library `boto3`:

```python
import boto3

dataset_path = "datasets/json_mode_dataset.jsonl"
bucket_name = "YOUR_BUCKET_NAME"
s3_path = "json_mode_dataset.jsonl"

s3 = boto3.client("s3")
s3.upload_file(dataset_path, bucket_name, s3_path)
```

The three arguments are the local file, the bucket name and the path within the bucket. The assistant substitutes his own file and bucket. When he launches the finetuning job, he refers to the uploaded file through `trainingDataConfig={"s3Uri": f"s3://{bucket_name}/{s3_path}"}`.